**One team is on Claude Platform on AWS, another on Google Cloud. How does each authenticate to the Usage and Cost Analytics API?**

Each uses its cloud's own credentials, not an Admin API key, and both beta endpoints (`/usage` and `/cost`) are available on both platforms.

On Claude Platform on AWS, send requests to that platform's base URL with its authentication. AWS IAM authorizes them through the `ListAccountUsage` and `ListAccountCost` actions.

On Claude Models on Google Cloud (Anthropic managed), call the organization-level base URL with Google Cloud credentials. The `/usage` endpoint needs the `usageAnalytics.list` IAM permission, and the `/cost` endpoint needs `costAnalytics.list`. A job that reads both tokens and spend needs both permissions.